**My router sends traffic to Claude Haiku 5.5, Claude Sonnet 5.6 and Claude Opus 4.8. For which of them can the API discard thinking from an account in bad standing?**

Two of the three: Claude Haiku 5.5 and Claude Sonnet 5.6. The Claude API can drop a thinking block produced by another account that is no longer in good standing, and the rule applies to requests to these models:

* Claude Fable and Claude Mythos models
* Claude Opus 5.6, Claude Opus 5.5, and Claude Opus 5
* Claude Sonnet 5.6 and Claude Sonnet 5.5
* Claude Haiku 5.5

Claude Opus 4.8 isn't among them. On a covered model, a drop doesn't fail the request, and the model responds without that block's reasoning.